Why would all traffic through an MCP tunnel in Claude Enterprise fail when adding the certificate authority (CA) raised no complaint? One thing to check is what kind of CA was uploaded and whether the tunnel has another one. The tunnel calls for a root that is both self-signed and private. When the uploaded certificate turns out to be an intermediate CA and it is the tunnel's only CA, this combination of a clean upload and failing requests is the expected result.